**`sessions.retrieve(...).status` check on reconnect (Managed Agents, Python)**

`sessions.retrieve(session.id).status` is checked each time the Claude Managed Agents reference custom tool loop connects or reconnects (Python 3.11+, `anthropic` 2.19.0+, beta sessions API). A value of `"terminated"` ends the loop. For any other status, it wipes its seen event IDs, tracked calls and call states, then replays the complete history through its event handler `track`, so earlier streams have no influence on the result.

```python
while True:
    async with await sessions.events.stream(session.id) as stream:
        if (await sessions.retrieve(session.id)).status == "terminated":
            break
        seen.clear()
        calls.clear()
        states.clear()
        done = False
        async for event in sessions.events.list(session.id):
            track(event)
        ...
```